Bidding never pauses on a live auction site, and its cluster drains nodes often. The operations lead asks how to replace the connection secret for Claude's link to the lot-catalog server without risking a gap.

For a Claude Platform MCP tunnel (research preview) deployed with the Anthropic Helm chart, stricter availability requirements call for programmatic access. In that mode a setup component authenticates through Workload Identity Federation, and the chart handles token rotation atomically. You increment `tunnel.tokenVersion` in `values.yaml` and run `helm upgrade` with `--set setup.force=true`.

Manual rotation has a window of exposure. Clicking **Rotate token** in the Claude Console invalidates the current token at once, and a pod that restarts with it (node drain, eviction, OOM) cannot reconnect until the Secret is updated and the rollout completes. A team that stays on manual provisioning should update the `mcp-tunnel-token` Secret promptly after rotating.